The anthropic-sdk-go repository, home of the Anthropic SDK for Go, is prepared for development with two scripts, run in this order:

```sh
$ ./scripts/bootstrap
$ ./scripts/lint
```

According to the repository's CONTRIBUTING.md, running them installs all the required dependencies and builds the SDK. The same guide adds that a contributor can also install Go 1.25+ manually, and it links to https://go.dev/doc/install for that.